The break-even between the 5-minute and 1-hour prompt cache settings is the share of paused turns at which both cost the same. For Claude Fable 5.1, Anthropic's triage measurement put it at 3.1% of turns. The surrounding results agree: the 5-minute cache was cheaper with no pauses ($2.42 against $3.09 per session), and the 1-hour cache was cheaper with 10% of turns paused ($2.96 against $4.50).